An application that picks up the active profile ahead of Workload Identity Federation is showing the behavior of older Anthropic SDKs: Python below 2.0, PHP below 1.0, and TypeScript below 1.0, which puts a `default` profile ahead of federation as well. In current SDK versions federation is checked before the active profile, because they follow the credential order of the `ant` CLI with its platform steps left out.